Twenty circles overlap in one corner of the screen, and a graduate student would like a button that spreads them out while keeping linked ones close together. The concept-map template of the playground skill, found in the Playground plugin of Anthropic's anthropics/claude-plugins-official repository, describes this as force-directed auto-layout for a playground, the self-contained interactive HTML file that the skill creates. The method is a simple spring simulation. There is repulsion between all pairs of nodes (the concepts), which pushes them apart. There is attraction along edges (the relationships), which pulls connected nodes together. The simulation iterates 100-200 times with damping. In the finished playground, auto-layout is one of the action buttons, alongside clear edges and reset.